A team paying $4.78 USD per coding attempt might want that nearer $3.30 USD and accept fewer passes. Anthropic measured such a trade from October 21 to 23, 2026, across 134 repository tasks on Claude Managed Agents. Cost fell to $3.35 USD while the pass rate slid from 72.1% to 68.8%; with a 113-word delegation system prompt on the orchestrator, the numbers were $3.27 USD and 67.9%. The change responsible was giving Claude Opus 5.5 at `medium` effort a Claude Haiku 5.5 subagent, also at `medium`, in place of working alone.